About 46 hours, counted from the request, is your window to get a failing bucket working again, with every workspace left on it; miss that and data can be lost. By about 72 hours after the request, Anthropic has stopped retrying the failed write and deletes the data. Anthropic-managed storage isn't a fallback, and recovery is impossible for anyone. These time limits govern failed writes to customer-owned storage under Enterprise Frontier Safeguards (EFS), in beta on Claude Platform.